**`resources` for memory stores on a self-hosted Claude Managed Agents session**

The `resources` list, spelled `Resources` in the C# and Go SDKs, is where you name the memory stores that a Claude Managed Agents session should attach. You fill it in when you create the session. A self-hosted environment, where your own worker process serves the session's sandbox, uses this list exactly as a cloud environment does. One session accepts up to 8 memory stores. Claude Managed Agents is in beta on the Claude API.